A C# developer at a furniture manufacturer gets an alert that the quoting agent has stopped working on a job. His current approach downloads the session's full history and scrolls to the bottom to find the reason.

One filtered request does this in Claude Managed Agents (beta). List the session's events, keep only the idle events, sort in descending order, and take one:

```
types = session.status_idle
order = desc
limit = 1
```

Parameter names vary by tool. In the C# and Go SDKs they are `Types`, `Order`, and `Limit`. With curl, the type filter is `types[]`. The CLI uses `--type`, `--order`, and `--max-items`.

The filter value must be the event name, `session.status_idle`, and not the webhook name, `session.status_idled`. The returned event carries `stop_reason`. A `stop_reason.type` of `requires_action` means that the session is waiting on him.